Model-based grading uses Claude to score an eval's outputs, and it is set up by writing a grader prompt for Claude. The Claude Cookbook recipe "Building evals" (March 3, 2024), whose Python code sets the model to `claude-opus-4-8`, describes Claude as highly capable of grading itself. According to the recipe, the method covers a wide variety of tasks that might historically have required humans, including analysis of tone in creative writing and accuracy in free-form question answering.